**Where the API key goes when listing session events**

A request to `api.anthropic.com` for the events of a Claude Managed Agents session (beta) has to present an API key. In the documented curl call for `GET /v1/sessions/{session_id}/events`, the key travels as a bearer token, read from the `ANTHROPIC_API_KEY` environment variable. The header that holds it is `Authorization`, shown on the last line here:

```bash
curl https://api.anthropic.com/v1/sessions/$SESSION_ID/events \
    -H 'anthropic-version: 2026-10-21' \
    -H 'anthropic-beta: managed-agents-2026-04-01' \
    -H "Authorization: Bearer $ANTHROPIC_API_KEY"
```